"Environment" is the Claude Managed Agents (beta) term for the configuration that determines where sessions run, a session being a running instance of an agent. There are two kinds of location. One is a cloud sandbox that Anthropic manages. The other is a self-hosted sandbox on your own infrastructure. Setting up an environment comes after creating the agent and before starting a session.